While setting up a new server, Marcus, an IT contractor for a small design agency, needs to see the token that belongs to one of the agency's tunnels. Later in the job he also wants to swap that token for a new one.

The Claude Tunnels API has two token endpoints, one for each need. Reveal Tunnel Token is the first:

```http
POST /v1/tunnels/{tunnel_id}/reveal_token
anthropic-beta: mcp-tunnels-2026-06-22
```

Rotate Tunnel Token is the second:

```http
POST /v1/tunnels/{tunnel_id}/rotate_token
anthropic-beta: mcp-tunnels-2026-06-22
```

Both use POST, including the reveal call, so Marcus shouldn't write that one as a GET. He replaces `{tunnel_id}` with the tunnel's ID. Each request requires the `anthropic-beta: mcp-tunnels-2026-06-22` header. The Tunnels API is in research preview and may change without a deprecation period.